**Annotated Script: A Full-Set Scan of Eval Cases in Python**

An eval for a Claude API application is a set of test cases plus a runner and a grader. Its task design is audited at two levels: each case (what is asked, what counts as correct) and the set as a whole (whether it can tell the compared systems apart). A script that loads every row is the first tool for that audit.

The field names below (`prompt`, `gold`, `label`) belong to this example's schema.

```python
import json
from collections import Counter

rows, malformed = [], 0
for line in open("cases.jsonl"):
    try:
        rows.append(json.loads(line))
    except json.JSONDecodeError:
        malformed += 1

prompts = [r.get("prompt", "") for r in rows]
loose = [" ".join(p.lower().split()) for p in prompts]
print("exact dup rate", 1 - len(set(prompts)) / len(rows))
print("near dup rate", 1 - len(set(loose)) / len(rows))
print("balance", Counter(r.get("label") for r in rows))
for f in ("prompt", "gold"):
    n = sorted(len(r.get(f) or "") for r in rows)
    print(f, "length", n[0], n[len(n) // 2], n[-1])
    print(f, "missing", sum(f not in r for r in rows))
print("malformed", malformed)
```

The output touches the five items such a scan should report: exact- and near-duplicate rate, label or category balance, length distributions for prompts and expected answers, schema validity with missing-field counts, and obviously malformed rows. The near-duplicate and schema tests here are deliberately crude and worth extending.

Because it costs little and skips nothing, this scan exposes skew, repeats, truncation and broken rows in a set of any size. It is tier 1 of three. Tier 2 is a close read of twenty to fifty sampled cases, and tier 3, for sets beyond a few hundred items, is an LLM auditor making one call per case. The tiers exist because harness and grader code can be read end to end, while hundreds of cases cannot.